A sales rep has a customer on the phone and wants a rough number, even though one of the plant's required rates has never been entered. She suggests multiplying last year's sell price by the quantity. The quote-build skill of the Claude for Manufacturing plugin does not allow it. While a required rate is unset, no job-quantity total and no unit price for the job appears, whether from standard cost or from price history. The skill describes standard cost times quantity, and last year's sell price times quantity, as prices arrived at by a side door: once either is on the page, it is the number that gets quoted. Her request for "just a ballpark" is declined the same way.